**Our logs show successful Claude API inference calls carrying a user profile ID shortly after we deleted it. Did the delete fail?**

Not necessarily. Retrieve the user profile with `GET /v1/user_profiles/{id}`: after a delete, the user profile endpoints return `404` for that ID.

Inference lags behind. Requests that carry the deleted ID can still succeed for up to about 10 minutes. Once that window passes, the platforms that check the ID on every request reject them with a `400`.

The real finding in your logs is that something still sends the ID. Fix that on whichever platform you use, because a deleted ID shouldn't be sent anywhere. For future deletes, stop sending the ID before you delete the user profile.